One alert to build for Enterprise Frontier Safeguards (beta) is a simple null check on each Safety Case file, the JSON request in which Anthropic asks your team to investigate a set of messages. When the checked value is an object, its `type` identifies an action that Anthropic took ahead of sending the case. Anything that isn't `null` should raise the alert. The field to test is `enforcement_action`.